# What to tell new contributors to a birdwatching tool

An open-source birdwatching log, written in Rust, is about to gain a feature that asks Claude to tidy up field notes. The maintainer is drafting the contributor guide and needs to list exactly what a newcomer's machine and project must have.

The Anthropic Rust SDK requires Rust 1.94.1 or later. The SDK's documented code samples are written for the latest stable Rust version, which matters to contributors who copy from them.

The project needs two dependencies. The first is the SDK itself. The second is Tokio, the async runtime, with its `macros` and `rt-multi-thread` features turned on:

```bash
cargo add anthropic
cargo add tokio --features macros,rt-multi-thread
```

The guide should also say that the Rust SDK is in beta, so minor releases before version 1.0 can include breaking changes.